`npx promptfoo@latest eval` is the command that runs the Promptfoo classification evaluation in Anthropic's claude-cookbooks repository. It is run from the `evaluation` directory. Two environment variables, `ANTHROPIC_API_KEY` and `VOYAGE_API_KEY`, must be defined before it runs. The full sequence in a terminal opened in that directory is:

```
export ANTHROPIC_API_KEY=YOUR_API_KEY
export VOYAGE_API_KEY=YOUR_API_KEY
npx promptfoo@latest eval
```